# Self-Test: Change or No Change?

On the Claude API, Claude Mythos 5.1 runs a prefix check on the thinking blocks you send back: `system`, `tools`, and earlier messages must match what preceded each block when Claude produced it. Decide whether each situation fails the check, then read the answer.

**1. You fix a typo in the user message from turn 1.**
It fails. Modifying, inserting, moving, or removing an earlier message counts regardless of role, and one reworded word in a tool description would count too.

**2. You tidy the text that sits before a thinking block in the same assistant message.**
It fails, because text ahead of a block in its own message is part of the comparison.

**3. Context editing changes what Claude reads.**
It passes. The check looks at what you sent, so context editing and compaction at a token threshold never count. On-demand compaction isn't covered by that guarantee and has separate conditions.

**4. You delete messages that come before a threshold compaction block.**
The API compares only `system`, `tools`, and messages starting at that block. One exception applies with async tools: each tool call still running at the block, and its last result before the block, is also compared.

**5. Your request is the same, but the MCP server now lists an extra tool.**
It fails. On the Claude API the fetched MCP tool list is what gets compared, which is why MCP connector users pin each server's tool list. Files sent by URL are likewise judged on fetched content.

**6. You make the edit from question 1, but the request goes to Claude Opus 5.**
No check runs. Only blocks produced by a model with preserved thinking, sent to such a model, are checked, and on the Claude API Opus 5 isn't one.